**Macrobond Assist in the Claude Plugin Marketplace**

Macrobond Assist is a plugin listed in the Claude marketplace at claude.com/marketplace/plugins/macrobond-ai-datafeed-mcp, where an "Add to Claude" link is offered. Its subject is macroeconomic data in the form of time series. A time series is a sequence of values for one measure recorded over successive periods. The listing says that Macrobond Assist connects Claude to 290M+ such series, that they are licensed, and that the connection supports data discovery, retrieval and analysis directly from AI workflows.

The listing opens with a tagline: "Spend your time on the analysis, not on finding the data". The way of working that it describes follows the same division of labor. A user states in plain language what they want to investigate, and the plugin takes on the search. By the listing's account, Macrobond Assist then does three things. It finds the relevant data, it shows where that data comes from, and it draws a chart. The stated purpose is verification, so that the user can check that the data is the right data before putting it to use.

Three short statements characterize the product: "Private by design.", "Grounded in trusted macro intelligence." and "Ready for institutional AI deployments." These phrases, like the 290M+ figure, are the listing's own claims about Macrobond Assist.